For UI design guidance, the Long-Horizon Coding Agent Demo (anthropics/riv2025-long-horizon-coding-agent-demo, no longer maintained) keeps `prompts/FRONTEND_AESTHETICS_GUIDE.md`. The AWS resources it needs, namely ECR, S3, CloudFront and IAM, are defined as a CDK stack in `infrastructure/`. Every management command is gathered in the `Makefile`. The frontend scaffold, built on React with Vite and Tailwind, is the directory `frontend-scaffold-template/`.